**Q: Which impact metrics should we pick first for Claude Code?**

Anthropic offers a starting set in three groups.

- **Time**, or how quickly work ships: pull request (PR) cycle time from open to merge, and code review turnaround.
- **Effort**, or how much work each change takes: review iterations per PR, plus review comments and rework per PR.
- **Volume**, or what freed-up capacity delivers: PRs per engineer, deployment frequency, and named bodies of work, meaning the specific backlog items teams shipped with that capacity.

Named bodies of work add a qualitative view alongside the counts. Anthropic describes the whole set as directional reference points, not rules.